Project ID and project number are two different identifiers for a Google Cloud project, and Anthropic's Verification Portal uses each at a different moment. When you link the project, you enter the project ID, not the project number. Once the link is complete, the portal lists the project by its project number, so the entry that you see doesn't match the ID that you typed.